On the Claude API, automatic model switching for Claude Sonnet 5.6 and Sonnet 5.5 starts out inactive. A fallback, meaning a re-run of a flagged request on another model, happens only after the API customer opts in and configures it. This differs from products such as Claude on the web and Claude Code, where switching is enabled by default for these two models.